For developers who want their Managed Agents resources kept as version-controlled files, Claude Code's `claude-api` skill carries a specific recommendation, added when the skill was updated in version 2.1.282. The command that the skill points to for holding those resources as files in version control is `ant apply`.